Prompts are a feature of MCP (Model Context Protocol) servers that lets the server's author define instructions ahead of time. Each prompt is a pre-built, high-quality set of instructions that a client connected to the server can use in place of writing its own prompt from scratch. A prompt works like a carefully crafted template: the author does the wording once, and the result is meant to perform better than what a user might come up with alone.